**YAML rules for `SKILL.md` frontmatter**

The frontmatter of `SKILL.md`, in a skill that an MCP server serves to Claude, is YAML with extra restrictions:

* Quote text that YAML can retype, such as `"yes"`, `"12:30"`, or `"0755"`.
* Leave out YAML anchors.
* Keep `---` out of values.
* Put a space after `&`, unless it is inside a word such as `R&D`.

Both allowed uses of `&` appear here:

```yaml
name: pdf
description: Fill & check R&D forms
```